# What the regulatory-legal Setup Interview Builds

Anthropic's claude-for-legal repository on GitHub includes a plugin called regulatory-legal, which watches regulatory feeds and compares new regulations against a user's policy library. The plugin maintains four things: a practice profile, a gap tracker, a policy diff archive and a comment-period calendar. The practice profile holds the user's watchlist of regulators, materiality thresholds and feed cadence.

That profile comes from a setup interview, started with `/regulatory-legal:cold-start-interview`. The interview learns which regulators the user actually watches, what "material" means to them and where their policies live. It records the results in a plain-text file that the plugin reads from every time, and any answer can be changed later.

The file matters because each digest, diff and gap report the plugin produces reads from it. The skill that defines the interview argues that a generic configuration gives generic output: "a default watchlist, a default materiality threshold, and a digest that treats every agency speech like an enforcement action." More specific answers, it says, make the digests quieter and more useful.

The raw material for the profile is narrow. Setup builds a fresh professional profile from the user's answers only, and the skill instructs Claude not to read the user's personal Claude history, other conversations or home-directory CLAUDE.md. One borderline case is addressed directly. When the user has mentioned something relevant earlier in the same conversation, such as a regulator or their sector, Claude is to ask before using it. The rule is that nothing gets folded into the configuration unless the user types it or approves it.